"Same analysis either way" is the framing Claude is directed to use when an owner has no ad connector and the review has to run from an exported file. Saying that the ad account is inaccessible and that only a limited review is possible is the response to avoid, since it makes the export route sound like an apology. The instruction comes from the ad-manager skill, which belongs to Anthropic's Small Business plugin.